This Claude API message begins a 400 `invalid_request_error` about extended thinking, the setting that fixes a thinking budget with `budget_tokens`:

```text
`max_tokens` must be greater than `thinking.budget_tokens`.
```

It appears when the budget equals or exceeds `max_tokens` and interleaving (thinking after tool results, enabled by the `interleaved-thinking-2025-05-14` beta on models where it works) isn't in effect. Raise `max_tokens` or lower the budget.